Brace-to-brace slicing, which takes everything from the first `{` to the last `}`, should be avoided on Claude Sonnet 5.5 replies to prompt-based JSON requests. The model occasionally writes a draft ahead of its final JSON, and the slice would capture both. Parse the last JSON value instead, confirm that it has the fields you expect, and retry once if it doesn't. In testing, that procedure left accuracy unchanged and made nearly every response usable.